**Who picks the release managers for the Model Context Protocol? Can any contributor volunteer?**

Only Maintainers are eligible. In the Model Context Protocol (MCP) project, both the primary and the secondary release manager come from the project's Maintainers, the people who steward a named area such as an SDK, a tool or a docs area. A Maintainer can put their own name forward.

The decision belongs to the Core Maintainers, the project-wide technical leadership. A candidate gets the role when more than half of them vote in favor. Lead Maintainers are counted in that voting group, and emeritus members are not. If a sitting release manager becomes unavailable, Core Maintainers can choose a replacement through the same nomination and vote.